Reading contracts one document at a time resolved just 53–64% of amendment chains in measurements by the authors of the Claude for Healthcare contracts skill, and in 80–98% of families with a displaced base term it asserted that term. When a whole amendment family went into a single extraction call, opus, fable, sonnet and haiku all reached roughly 87–93% chain resolution, and the stale-term trap rate dropped to 0–8%. From this the skill's README concludes that amendment-chain resolution depends on architecture rather than on the model.